**Walkthrough: wording an unpaid-invoice letter**

An unpaid invoice shows how three parts of the /demand-draft skill work together. The skill belongs to the litigation-legal plugin in Anthropic's claude-for-legal repository, and this walkthrough assumes no seed doc (provided template letter) exists, so Claude uses the payment demand skeleton.

The letter opens with one paragraph on the parties and their relationship. It then states the obligation, where it comes from (a contract section, invoice or order) and the dates. The default comes third: what is owed, when it was due, and what did or did not happen. Here the rule of specificity over adjectives matters. The skill prefers a dated statement like "On March 14, 2026, you sent X" to "You repeatedly and improperly sent X," since adjectives are a tell that the facts are thin.

Where a sentence could be softer or firmer, the draft shows both versions in this format:

> *The attached invoice of $X remains unpaid.* [or more assertive: *You have failed to pay the attached invoice of $X, due [date].*]

Next is the demand itself, with a specific amount, a deadline and a method of payment. The consequences paragraph can draw on referral to counsel, interest, fees, collections and litigation, and its wording tracks the tone posture. A `relationship-preserving` letter says "We hope to resolve this without further action." A `measured` one says "If not cured within [N] days, we will consider our options, including litigation." A `scorched-earth` one says "Failure to cure within [N] days will result in immediate legal action, including [specific relief]."

A preservation notice follows if relevant, and the signature block closes the letter.